**Four mistaken assumptions about EFS and a Cloud Storage bucket**

Teams planning customer-owned storage on Google Cloud Storage for Enterprise Frontier Safeguards (EFS, in beta) can start from any of these beliefs. Each one is wrong.

**"It's our bucket, so we can look at what's in it."** The bucket lives in your cloud account and keeps the workspace's Sealed Safety Data, but your team can't read that data.

**"Any cloud engineer can connect it."** Getting the setup file and connecting the bucket are jobs for an Organization Admin in the Claude Console. For Claude Models on Google Cloud (Anthropic managed), look for the person with `roles/claude.admin` on the Google Cloud project whose organization will use the bucket.

**"With the Admin API we never open the Console."** The API handles the first and last steps, which are registering the bucket and activating it. The step between them, creating the bucket, uses a Terraform file that comes from the Claude Console. Teams that skip the API create the bucket with Terraform and connect it in the Console.

**"We see the Configure button, so Cloud Storage is ready to choose."** On Claude Platform, a **Configure** button beside EFS on the Console's Programs page shows that the organization has access to EFS. The storage option is a second check. Go to the Data retention page, select **Organization** at the top, and see whether **Google Cloud Storage** can be selected under **Connect storage**. When it can't, the Anthropic account team is the next contact, ahead of part 1 of the setup, where you check your Google Cloud organization policies.